Ibrahim works without a mouse. Claude asks his permission to run a command in VS Code, and the option he wants says the approval will apply to "all projects". He would like it to last for the current session only, but he sees no way to alter that from the keyboard.

In the Claude Code VS Code extension, some permission prompt options save your approval, and the option's label says where it is saved, such as "all projects" or "this session". The arrow keys change that location. Ibrahim moves focus to the option and presses the `Left` or `Right` arrow key, checking the label as it changes.

Only the options that save an approval carry such a label. Changing the location by keyboard requires Claude Code v2.1.268 or later.